**Q: When I ask Claude to generate a plugin agent, it's worth naming my tech stack and the kind of results I want back, correct?**

Correct, according to the AI-Assisted Agent Generation Template in the plugin-dev plugin (anthropics/claude-plugins-official), which advises stating both project context and output expectations. For context, its example ties the stack to what the agent checks:

```
"Create a code review agent. This project uses React and TypeScript, so the agent should check for React best practices and TypeScript type safety."
```

For output expectations, it shows a request for a performance agent:

```
"Create an agent that analyzes performance. It should provide specific recommendations with file names and line numbers, plus estimated performance impact."
```

The first request tells Claude what the project is built with, and the second tells it what the agent's findings should include.